A data engineer has been leaving API tokens in environment variables inside each Claude Code session so that scripts can reach a warehouse service and a ticketing system. She wants the credentials attached on the way out instead.

The self-hosted Agent Proxy, which runs in her network, can add a credential to a session's request. It draws from three sources:

- **Its secrets file**, a YAML file on the proxy's machine, where the proxy reads the secret itself.
- **Its own cloud identity**, on AWS or Google Cloud, where it signs requests or gets tokens as the machine or pod it runs on.
- **The organization's settings**, meaning credentials saved in a bundle in **Organization settings > Claude Tag**, which Anthropic stores.

For the ticketing token, her choice between the first and third source decides whether her side or Anthropic stores it.